"Help me furnish a first apartment" is the kind of request a furniture retailer's product manager wants the store's assistant to handle. It takes several searches, and she needs to know that the result shows up as a proper plan and doesn't drift over the customer's spending limit.

That work belongs to the `planning-goals` shopping flow, which uses `search_products` and the presentation tools `present_plan` and `present_guide`. The `/add-commerce-flow` command of the commerce-builder plugin for Claude Code (repository anthropics/commerce-agents) names three behaviors that the flow's starter eval cases should pin. The plan renders in `present_plan`, which the case checks with `ui_components`. The fan-out searches, meaning the several product searches a plan triggers, fit within `max_tool_calls`. The budget holds across steps of the plan. The cases go into the project's `evals/` directory with real ids from the retailer's catalog.